Reloading the page does not lose the conversation between the two agents, because their messages to each other are stored as persisted session events. Extra plumbing is also unnecessary: the reviewer's thread sits within the same Managed Agents session, and its lifecycle events show up on the stream the browser is already connected to. A queue, a webhook and a second session are all avoided, and the only addition is one more agent. This is how the plan review works in the road trip planner quickstart in anthropics/claude-quickstarts.